The rule behind `each tool_use must have a single result`, as it applies to async tools in the Claude Messages API, concerns spacing: a response from Claude must stand between any two results of the same call. Two progress updates sent in a row break the rule. So can leaving one of Claude's responses out of `messages` because it was empty or because `max_tokens` cut it off. The request then fails with a 400 `invalid_request_error`.